Non-tool results passed to a request with thinking have a model-specific effect on Claude's messages cache. On Claude Opus 4.5 and later Opus models, Claude Sonnet 4.6 and later Sonnet models, Claude Haiku 5.5, and every Claude Fable and Claude Mythos model, thinking blocks are preserved by default, so the prompt cache remains valid. Other models strip all previously cached thinking blocks from context, and any messages following those blocks are removed from the cache. The tools and system caches stay valid in both cases.